The basic hallucination minimization strategies for Claude are three in number. The first allows Claude to say "I don't know" when it is uncertain. The second uses direct quotes from the supplied text as factual grounding. The third verifies claims with citations. All three target hallucination, meaning output that is factually incorrect or inconsistent with the given context.